A finance-minded engineering manager worries about long agent runs left going overnight. Her team's workaround is a timer that someone remembers to set, and she would rather have a hard limit on what each run can cost.

Claude Managed Agents on Amazon Bedrock (beta) offers this through the optional `budget` field of `POST /anthropic/v1/sessions`. It sets an enforced spend ceiling for the session. A request that omits `budget` creates an uncapped session, so her team needs to include the field on each session they want limited.

One condition applies: every model the session can run must have a list price. That covers the agent's own model and the model of each agent in its `multiagent` roster. If any of them lacks a list price, the request fails with a 400 error. A service that does not support `budget` also returns a 400 error, naming the field.